**Long foreground sleeps on Bedrock, Vertex, and Foundry**

Long foreground sleeps stopped being allowed in Claude Code when it runs on Bedrock, Vertex, or Foundry, or when telemetry or nonessential traffic is turned off. That block extended to these setups in release 2.1.310 of Anthropic's coding tool. The same changelog entry records what those setups gained: plugin monitors and the Monitor tool.